**When a customer's organization choice blocks approval**

The customer, not the developer, picks the Claude organization on the approval page of Linked billing (beta, Claude API). Say a design department linked the company's organization last month under one user profile, the developer's record for a customer. Now the sales department, tracked under a separate profile, tries to approve the same app and chooses that same organization. The approval doesn't go through, since the organization is taken by the first profile. The error for this case is `user_profile_already_linked`.